**Q: I'm building an online store with Claude Code, and I gather several small prompts beat one complete spec. Correct?**

Correct, according to Anthropic's guide on scaling agentic coding. Rather than "build a complete e-commerce system," it advises sequential prompts that each have a single, clear objective: "Create the database schema," then "implement product catalog API," then "add shopping cart functionality." The guide makes a related point about incremental refinement, which means starting with basic functionality and improving it iteratively. It says that "Create a simple user login form" followed by "add input validation" and then "implement password strength requirements" builds better results than trying to specify everything upfront.